/monday-brief, a skill in the Claude for Small Business plugin, can be started with a plain-language prompt that names the tools and the output wanted. For example:

```
Help me build a Monday morning brief every week in Slack. Pull my cash position from QuickBooks, incoming settlements from PayPal, pipeline movement from HubSpot, and what's on my calendar this week. Tell me the three things that need my attention today.
```

With the plugin installed and set up in Claude, this request runs the skill, which reads the connected tools and writes the brief.